The Promptfoo suite in the claude-cookbooks summarization guide combines three custom evaluations with one out-of-the-box test. The custom ones are `bleu_eval.py`, `rouge_eval.py` and `llm_eval.py`. The out-of-the-box one is Promptfoo's contains method. This mix reflects the two options that Promptfoo gives: it offers various built-in test types, and it also lets users define their own.